Identifying a plugin inside Claude Code, detecting conflicts between it and other plugins, and (optionally) namespacing its commands all rely on one unique identifier. A plugin author supplies that identifier as a kebab-case string, such as `"test-automation-suite"`, in the plugin's manifest, `plugin.json`. The field that carries it is `name`, and the manifest reference in Anthropic's plugin-dev plugin marks it as required.

```json
{
  "name": "test-automation-suite"
}
```